Halfway through a recipe, a college student realizes he has no shallots, decides he wants his steak cooked longer, and notices he did two steps in the wrong order. He would hate for a cooking guide to send him back to the beginning.

In Gambit Robotics' device, according to Anthropic's case study, Claude updates the plan without restarting when users swap ingredients, change doneness preferences or go out of order. Throughout the session it keeps everything in context: the recipe, prior steps, elapsed time, user preferences and what just happened. It also watches the stove using vision and thermal data and adjusts its guidance to what is actually happening. When something is unclear, Claude in Gambit's device pauses or asks instead of guessing.